Wealthbox and Zocks each have a connector in Claude for Financial Advisors, Anthropic's suite for advisory practices, where a connector gives Claude access to a tool that advisors already use. The Wealthbox connector links Claude to client records and meeting history to power onboarding, meeting prep and follow-up. Zocks is the AI meeting assistant for financial advisors, and its connector brings Claude the client intelligence it captures from conversations, including profiles, goals, life events and commitments.